**Can a subagent have subagents of its own?**

No. Delegation in Claude Managed Agents, a beta feature, goes a single level deep, from the delegating agent to the agents that it lists. A director, manager and worker hierarchy therefore can't be saved. If the director's definition names a manager that has its own `multiagent` block, the create request is refused with a 400 validation error, and so is an update that references one. This one-level limit covers `subagents.predefined_agents` as well as `workflows.predefined_agents` under the `multiagent_20261001` type, which isn't offered on Amazon Bedrock.